**Managed Agents requests from cloud sessions**

Managed Agents requests are among the Claude API calls blocked for other organizations' credentials in Anthropic-hosted Claude Code cloud sessions with **None** or **Limited** network access. Allowing organizations on the plan's **Capabilities** page doesn't restore all of them. Many requests that create or change Managed Agents resources, such as ones that send session events or run a deployment, fail whichever organizations you allow. Run a program that makes them outside the cloud session.